**Questions and answers about `max_tokens: 0` on the Claude API**

*What does a request with `max_tokens: 0` do?*
It pre-warms the prompt cache. The Messages API reads the prompt, writes the cache at any `cache_control` breakpoint, and returns an empty `content` array with `stop_reason: "max_tokens"`.

*Our code already warms the cache with `max_tokens: 1`. Is a change worthwhile?*
Yes, provided the request allows a zero budget. With zero, nothing is generated, so the code has no stray token to ignore and the bill shows no output tokens. A reader of the code can also tell at once that the call expects no answer.

*Which requests do not allow it?*
Four settings cause an `invalid_request_error` when combined with `max_tokens: 0`:

- streaming, set with `stream: true`
- extended thinking, set with `thinking.type: "enabled"`
- structured outputs, set with `output_config.format`
- a `tool_choice` of `{"type": "tool", ...}` or `{"type": "any"}`

Each of them implies some output, and a budget of zero tokens cannot deliver any.

*Can the warm-up go into a Message Batches request?*
No, `max_tokens: 0` is rejected there as well. Pre-warming exists to lower time-to-first-token, the wait before a response begins, and that measure has no bearing on batch processing. An entry written while a batch runs would also probably be gone before the follow-up request arrived.

*Is one warm-up at deployment enough?*
Only if real traffic follows soon. The entry is subject to the ordinary cache TTL (time to live). Under the default 5-minute cache, keeping it warm takes a fresh pre-warm request at least every 5 minutes. An application whose users are silent for longer stretches should switch to the 1-hour cache duration.